After every run, Lena opens the mock documents beside the agent's board briefing and compares them line by line, looking for statements that disagree. She is a data analyst working through the Chief of Staff breakout in Anthropic's agent-sdk-workshop repository, and the manual check is slowing her down.

The breakout suggests an experiment for this concern: add the `verifier` sub-agent. A sub-agent is a helper that the main agent can delegate to, and the starting config enables only `summarizer` and `writer`, so `verifier` is off until she adds it to the component selection in `config.py`. The question to test is whether the agent then catches the moment when it is about to put something in a briefing that contradicts the documents. It is an experiment rather than a guaranteed result, so Lena reruns `./workshop breakout chief-of-staff` and reads the output to find out.